**Q: So I asked Claude to look up an address using Akil — New York City and nothing came back. That means there are no records for it, yes?**

It doesn't. The Akil listing in the Claude plugin marketplace warns about exactly this case: "No results does not prove that no records exist." Akil offers read-only access to NYC public records, and its listing advises checking four things before you draw conclusions: source references, reporting periods, coverage, and result limits. For your address, the empty response shows only that this lookup returned nothing. The same four checks apply when a search does return records.